Australia's Privacy Act and China's PIPL are two of the seven regulations that the compliance-check skill in Anthropic's legal plugin lists for monitoring beyond GDPR and CCPA/CPRA. The skill distinguishes the Privacy Act by the Australian Privacy Principles (APPs) and a notifiable data breaches scheme. It distinguishes PIPL by strict cross-border transfer rules, data localization requirements and oversight by the CAC. As with all its regulatory content, the skill says this is not legal advice and should be verified, since requirements change frequently.